# What the data-context-extractor Skill Produces

Anthropic's GitHub repository anthropics/knowledge-work-plugins contains a `data` plugin, and one of its skills is `data-context-extractor`. The skill ships with a file, `references/example-output.md`, that shows what a generated skill looks like once the bootstrap process has finished. The company in that file is fictional: an e-commerce business called "ShopCo" that keeps its data in Snowflake.

The generated skill is split across several files. A main `SKILL.md` holds the general context, and each business domain has its own reference file: `references/orders.md`, `references/customers.md` and `references/products.md`. A table titled Knowledge Base Navigation inside `SKILL.md` ties them together through three columns, Domain, Reference File and Use For. The Orders row, for instance, points to `references/orders.md` for order tables and for calculations of GMV and NMV (Gross and Net Merchandise Value).

After its frontmatter, the ShopCo `SKILL.md` presents seven parts in this order:

1. SQL Dialect
2. Entity Disambiguation
3. Business Terminology
4. Standard Filters
5. Key Metrics
6. Knowledge Base Navigation
7. Common Query Patterns

The example file ends by listing eight things that it says the ShopCo skill demonstrates. They are complete frontmatter with a triggering description, dialect-specific SQL notes, clear entity disambiguation, a terminology glossary, standard filters as copy-paste SQL, metric definitions with formulas, navigation to reference files, and real, runnable query examples. The first item corresponds to the frontmatter, and the remaining seven follow the same sequence as the seven parts of the body.